**An uploaded skill that still needs switching on**

Priya runs payroll for a landscaping company. She uploaded a ZIP file with her monthly reporting instructions to Claude, saw it appear in her list, and wants to know what comes next.

Her upload is a custom skill: a folder with a `SKILL.md` file of instructions that Claude loads when a task matches the skill's description. The first step after uploading is to turn the skill on, and the route depends on the app:

- **claude.ai**: go to your skills at claude.ai/customize/skills/yours.
- **Claude desktop app**: select **Customize** in the sidebar, then **Skills**. If the sidebar shows **Plugins** instead, select that.

From there, Priya turns the skill on. She can then send a request for the monthly report and confirm that Claude loads the skill.